A clean comparable company sheet uses 3-4 colors in total and avoids greens, oranges, reds and multiple accent colors, unless the user's template calls for something else. Under that rule, statistics rows are light grey `#F2F2F2` with black text and labels aligned left, while company data sits on white. Pale blue such as `#D9E1F2` marks column headers, whose text is black, bold and centered. Full-width section header rows carry white bold text on `#1F4E79` or `#17365D` navy. Anthropic sets out this blue and grey default in the comps-analysis skill of its anthropics/financial-services repository.